A drafted standup update goes to the user first, who can look it over, edit or adjust it, or ask Claude to post it to a particular Slack channel. This is the sixth and last step of `standup`, a command in the partner-built Slack plugin of the anthropics/knowledge-work-plugins GitHub repository. Its wording is: "Present the standup to the user for review. They can edit, adjust, or ask you to post it to a specific channel."